**Making a request clear to Claude**

To get across precisely what a task is and what kind of reply is wanted, a developer working with the Claude API can draw on a set of prompt-writing techniques. Giving the prompt structure with XML tags is one of them, multishot prompting is another, and many more best practices sit alongside those two. Their purpose is to help Claude grasp both the request and the desired way of responding. Together these techniques make up prompt engineering.